**Claude Opus 4.7 and 13 other models: location of between-call reasoning**

Claude Opus 4.7 always places its reasoning between tool calls in thinking blocks, the Claude API content blocks that carry reasoning. The same is true of these models:

- Claude Opus 5.6, Opus 5.5, Opus 5, and Opus 4.8
- Claude Sonnet 5.6 and Sonnet 5.5
- Claude Fable 5.2, Fable 5.1, and Fable 5
- Claude Mythos 5.2, Mythos 5.1, Mythos 5, and Mythos Preview